Retro prep doesn't have to take up someone's Friday afternoon. Claude Cowork can run `/tech-debt` on the cycle that just closed and `/standup` on the last two weeks, save both documents to `Platform/retros/<sprint>/`, and post the handoff to #oncall-platform, repeating every Friday at 3pm. Those two skills come from the Engineering plugin. The feature that makes the job recur is the scheduled task, which you create either through a request to Claude or from Scheduled in the sidebar.